**Questions and answers: records and writes in the supplier escape chain**

These answers cover `supplier-escape-to-alternate-source`, the skill in the Claude for Manufacturing plugin that carries a supplier-caused defect from the quality team to an alternate-source request for quote.

**What passes the finding from quality to purchasing?**
The supplier-caused flag does, and its contract is `shared/contracts/supplier-caused-flag.md`. According to the skill, no other cross-area handoff exists in the plugin.

**Will the flag appear in the chat as YAML?**
No. Under the plugin's `shared/replies.md`, Claude saves a record that is handed to another skill and summarises it, and never pastes it as raw YAML.

**Whose name goes on an approval?**
Claude asks for the name. It is told never to take it from the account.

**What if the flag has not been approved?**
The chain blocks, and the flag is reported as needing an owner.

**Where do memory blocks go?**
They are written where the plant's memory lives, again following `shared/replies.md`.

**Which skills write to the Quality Register?**
Two members of the chain do. `ncr-writeup` handles the nonconformance step and `root-cause-capa` handles the 8D corrective action step. Each writes its row and updates the site's register dashboard per `shared/live-dashboard.md`, and the supplier-caused flag is included in that.

**Does the chain write a register entry of its own?**
It does not. The skill states, "This chain adds no third write."

**Does the sourcing material end up in the register?**
The Supply Chain page stays outside it. That page is offered in the conversation and never becomes part of the register.